**Same cache-read price on two differently priced models?**

*My math gives $0.20 per million cached tokens for both Claude Opus 5.5 and Claude Fable 5.2, though Fable's input costs double. Did I slip?*

Your math is right, because prompt cache reads are a different share of the base input price depending on the model:

- **5%:** Claude Opus 5.6, Opus 5.5, Sonnet 5.6, Sonnet 5.5
- **2.5%:** Claude Fable 5.2, Mythos 5.2, Fable 5.1, Mythos 5.1
- **10%:** the general rate otherwise

Claude Opus 5.5 charges 5% of $4, and Claude Fable 5.2 charges 2.5% of $8. Each comes to $0.20 per million tokens. Claude Sonnet 5.6, at 5% of $2, works out to $0.10. Store the percentage per model, since no single rate covers them all.